**File search tools the main conversation lacks**

Leila works on a large mobile game repository from her MacBook. Her main Claude Code conversation doesn't have the Glob and Grep tools, so she assumes that a research subagent can't have them either and plans to leave them out of its definition.

That assumption is too strict. A subagent normally inherits its tools from the main conversation, but Glob and Grep are a special case: on macOS, Linux, and WSL, a subagent can receive them even when the main conversation doesn't have them. Both tools are also among the built-in tools that a background subagent keeps, and background is the default.

Leila can therefore keep them in the `tools` field:

```yaml
---
name: safe-researcher
description: Research agent with restricted capabilities
tools: Read, Grep, Glob, Bash
---
```

With Bash in that list, the subagent can still change files.